**Same multiagent code, two self-hosted servers: should I expect the same behavior?**

*My coordinator agent hands work to other agents. We have a staging server and a second team's server, both self-hosted Claude Managed Agents. I figured the API is the API, so dynamic workflows would act alike on both.*

The API is the same, but the configuration may not be. On a self-hosted Claude Managed Agents server, the server's settings can limit dynamic workflows or turn them off completely. Two servers can therefore differ in what they allow for multiagent orchestration. Before you rely on dynamic workflows, check each server's settings, or ask the person who runs it. For handing work to other agents in general, the hosted Multiagent orchestration guide is still the place to find examples.